**What do I actually get when I add PDF Viewer to Claude?**

The PDF Viewer plugin for Claude lists three kinds of parts under "What's included". The first is a component named "PDF", labeled "Runs on your computer". The second is a skill called `view-pdf`, described as an interactive PDF viewer. The third is a set of four slash commands, meaning commands whose names begin with a forward slash:

- `/annotate`
- `/fill-form`
- `/open`
- `/sign`

That makes one local component, one skill and four commands in total.